**How do I get the next page of Workspace members?**

*I called the Claude API's List Workspace Members endpoint and got the first batch. What do I send to continue from where it ended?*

Use `last_id`. In the List Workspace Members response, `last_id` holds the last ID in the `data` list, and passing it as the `after_id` query parameter fetches the next page. With that value saved in a shell variable called `LAST_ID`, the follow-up request is:

```bash
curl "https://api.anthropic.com/v1/organizations/workspaces/$WORKSPACE_ID/members?after_id=$LAST_ID" \
    -H 'anthropic-version: 2026-10-21' \
    -H "Authorization: Bearer $ANTHROPIC_API_KEY"
```

The field's type is string or null, so check that you have a string before reusing it. The response's `has_more` boolean tells you whether further results remain.